**Missing browser sign-ins, dropped SSH work, and a sign-in that lasts one run**

Several symptoms together point to one cause in a third-party (3P) deployment of Claude Desktop: the built-in browser has no saved sign-ins, SSH work ends, certain features fail, and the sign-in holds only until Claude is quit. They fit a computer whose Windows secure storage or Mac keychain could not be opened, a case that v20.12914.0 handled this way from 2026-12-31. A Mac's keychain may open on a fresh launch, so the first step there is Restart Claude.